**Simple helpers that inherit a heavy setting**

Beatriz works on a compiler and keeps her Claude Code session at a high effort level. The subagents that Claude starts for her, helper agents that take on parts of a task, mostly search files and collect results. She kept lowering the session's effort before such jobs and raising it afterwards, because the helpers inherited it.

Claude Code 2.1.316 (October 31, 2026) added `CLAUDE_CODE_SUBAGENT_EFFORT` for this. The variable sets the effort level that subagents run at when nothing else names one, instead of inheriting the session's level.

Beatriz sets `CLAUDE_CODE_SUBAGENT_EFFORT` to the level she wants for helpers and leaves her session alone. The condition matters: the variable applies only when nothing else names an effort level for the subagent, so a level named elsewhere is not replaced by it.